**After I re-add the withdrawn wait tool with a system message, do I send that message once or on every request?**

That depends on whether you use a message thread. In the Claude Messages API, you undo a `tool_removal` of the wait tool by placing this message at the end of `messages`, after the last `user` message:

```json
{
  "role": "system",
  "content": [
    {
      "type": "tool_addition",
      "tool": { "type": "tool_reference", "name": "wait" }
    }
  ]
}
```

Without a thread, this `system` message has to remain in `messages` on later requests too, so store it with the rest of your history. On a message thread, include the block in the continue request that sends the tool result. In both cases the reference points to the wait tool's entry in `tools`, so that entry must be kept.